**What a Claude Code hook can run**

Once an event fires and its matcher matches, Claude Code can run a shell command, call an HTTP endpoint, call an MCP tool, send an LLM prompt or spawn an agent. Those five options map to the types `"command"`, `"http"`, `"mcp_tool"`, `"prompt"` and `"agent"`, the last of which is experimental. Each is declared as an object in the inner `hooks` array, and that object is called a hook handler.

```json
{ "hooks": [ { "type": "command", "command": "/path/to/lint-check.sh" } ] }
```